# The four layers of a WPF app on the Zoom Video SDK

A WPF application written in C# reaches the Zoom Video SDK for Windows through a stack of four layers, as laid out in the UI Integration Guide of the Zoom plugin (part of Anthropic's knowledge-work-plugins repository on GitHub).

At the bottom is the native C++ SDK, `videosdk.dll`, which issues callbacks carrying raw video frames as `YUVRawDataI420`. Above it sits the C++/CLI wrapper, `ZoomSDKManager`, which connects native code to .NET. It uses `gcroot<T^>`, the pattern by which a native handler stores a reference to a managed object, and it converts frames from YUV to RGB. This wrapper is not WPF-specific: the guide has WinForms apps use the same one, with WPF needing additional handling of its own.

That handling lives in the two upper layers. The C# interop layer, `ZoomSDKInterop`, turns each Bitmap into a BitmapSource, the WPF video frame type. The top layer is the WPF window, `MainWindow`, which works with BitmapSource and with the Dispatcher for UI threading.

The event arguments passed between those two layers reflect the change of type. Their `Frame` property is a BitmapSource instead of a Bitmap, and a `UserId` string accompanies it:

```csharp
public class VideoFrameEventArgs : EventArgs {
    public BitmapSource Frame { get; set; }  // WPF type
    public string UserId { get; set; }
}
```

The overall flow matches WinForms except in these upper layers. The interop layer receives a Bitmap from the wrapper, converts it through a PNG stream or a WriteableBitmap, calls `Freeze()` for cross-thread safety and fires a WPF-compatible event. `MainWindow` receives the BitmapSource, checks `Dispatcher.CheckAccess()` and sets `Image.Source`.